# Server-side and client-side compaction for Claude agents compared

Long computer use sessions on the Claude API can be shortened by compaction, which swaps the conversation history for a summary. Anthropic's May 13, 2026 guidance on computer and browser use, written for the Claude 4.6 family (Opus 4.6, Sonnet 4.6, Haiku 4.5) and Claude Opus 4.7, describes two ways to run it with the same summarization prompt.

| Question | Server-side (beta) | Client-side |
|---|---|---|
| Who watches the token count? | The API, which summarizes automatically when input tokens exceed a trigger threshold | Your code, which reads total input tokens from the response's usage field after each API call |
| Where does the custom prompt go? | In the `instructions` parameter of `context_management`, where it fully replaces the default prompt | In the system prompt of a summarizer model |
| How are recent screenshots kept? | By setting `pause_after_compaction`, which attaches the most recent messages across compaction events | By rebuilding history as the summary plus a few recent screenshots |

Anthropic calls the server-side route the simplest way to use the prompt. The client-side route suits a model that doesn't support server-side compaction, or a developer who wants full control. Its trigger is a threshold you choose, for example 90% of the context window; after the history is replaced, the agent loop continues.

Choosing the server does not remove all client work. Anthropic recommends mirroring the server's truncation: when a response reports that compaction occurred, everything before the compaction marker should leave the local messages array before the next turn. In its example function, `truncate_to_last_compaction`, the core logic looks for the `"compact"` entry among the applied edits and slices from the index that entry gives:

```python
compaction = next(
    (e for e in context_mgmt["applied_edits"] if e["type"] == "compact"),
    None,
)
if compaction is None:
    return messages

keep_from = compaction["message_index_after_compaction"]
return messages[keep_from:]
```

Here `context_mgmt` is the response's `context_management` value.